`output_config.format` (structured outputs) and Message Batches both rule out the `max_tokens: 0` keep-alive on Claude Fable 5.2, Claude Fable 5.1 and their Mythos counterparts. A keep-alive re-sends the previous request to refresh a Claude prompt cache entry, but these two request types cannot be reshaped into one. To bridge 5-60 minute gaps for them, use the 1-hour TTL (time-to-live) instead:

```json
"cache_control": {"type": "ephemeral", "ttl": "1h"}
```